**Q: I'm parsing MCP sampling responses and need to spot when the assistant wants to run a tool. What does that block look like? I was expecting the parameters under `arguments`.**

Look for `input` instead. In the Model Context Protocol (MCP) 2026-07-28 schema, the assistant's request to call a tool is a `ToolUseContent` block:

```json
{
  "type": "tool_use",
  "id": "call_abc123",
  "name": "get_weather",
  "input": {
    "city": "Paris"
  }
}
```

Four fields are required: `type`, which is always `"tool_use"`; `id`, a unique identifier for this tool use; `name`, the tool to call; and `input`, the arguments, which conform to the tool's input schema. An optional `_meta` may also appear. `ToolUseContent` is deprecated as of protocol version 2026-07-28 (SEP-2577), and it stays in the specification for at least twelve months.